**Getting Claude to read a bot's pull request comments**

If a bot such as a linter comments on your pull requests, you can have Claude Code read those comments too while Claude works on the pull request. Consider first whether you trust the bot: what a comment says can cause Claude to run commands or push changes, and author filtering doesn't act as a security boundary. To include it, type a plus sign and the bot's name after `/ship` or `/steward`, for example `/ship +my-lint-bot`. The general form of the argument is `+botname`.